The finance lead at a small software company is pushing to switch to a cheaper AI model and asks why anyone would pay more. ChatPlace CEO Ilia Pankratov gave his reasoning in Anthropic's case study of his company, which builds AI tools for Instagram creators. "Claude models come at a premium, and we chose them anyway," he said. His argument rests on what ChatPlace sells: "Our entire product is text: carousels, DM responses, Reels scripts," and the quality of that text is the value proposition. When AI represents a creator to their paying customers, Pankratov said, poor quality doesn't just reduce results, it "destroys trust and kills retention." For ChatPlace, the higher price was weighed against losing users.